**Comparing `bugs` and `test-local-changes` in the Qlane plugin**

The Qlane plugin for Claude ships with three components, named `bugs`, `setup-env` and `test-local-changes`. Two of them, `bugs` and `test-local-changes`, both deal with how an application behaves under test, but they start from different material and apply at different moments.

| | `bugs` | `test-local-changes` |
|---|---|---|
| Starting point | A pull request or a recent test run | Uncommitted local changes |
| Timing | After Qlane has produced findings | Before a pull request is opened |
| First action | Shows what Qlane found | Asks Qlane to plan what should be tested for the current diff |
| Next action | Locates the likely cause in the repository | Exercises the planned cases against the running app by driving the browser |

With `bugs`, the developer reads results that already exist. The component presents defects, failing cases and blocked cases, together with the steps to reproduce them and their evidence. From there it turns to the repository and points to the likely cause.

By contrast, `test-local-changes` begins with code that has not yet been committed. The diff, which is the set of differences in the working copy, is what Qlane plans against, and the resulting cases are then tried in a browser on the running app.

A developer with unfinished edits on a laptop would therefore reach for `test-local-changes`, while one looking at Qlane's results on an open pull request would use `bugs`.